**One cloud platform brings Anthropic's terms into play**

Sending self-hosted Claude Managed Agents model calls to a cloud platform doesn't always mean that the cloud agreement alone governs them. It governs, retention terms included, on Amazon Bedrock and on Claude Models on Google Cloud (Google managed). Calls through a model gateway inherit the terms of whichever provider receives them. A model's own retention requirement, if it has one, applies on any platform that offers the model. The case where Anthropic's data use terms apply to the calls, whichever of the two hosting options you use, while Microsoft's terms also cover your use of the platform, is Microsoft Foundry.